**How Citations works on the Anthropic API**

Citations is an API feature that Anthropic announced on June 23, 2025. It lets Claude ground an answer in source documents by referring to the exact sentences and passages that it used, with the aim of making outputs more verifiable and trustworthy. The behavior described here is what Anthropic set out at launch, when the feature was offered for the new Claude 3.5 Sonnet and Claude 3.5 Haiku.

The basic arrangement is simple. A user places source documents in the context window, the text that the model is given to work from, and then queries the model. Claude automatically cites those claims in its output that are inferred from the supplied documents.

Underneath, the work happens in two stages. In the first, the API prepares the material. With Citations enabled, it takes the user's PDF documents and plain text files and splits them into sentences, a step called chunking. These sentence chunks go to the model together with any user-provided context and the query itself. Users can also supply their own chunks for the documents instead of relying on the sentence split.

In the second stage, Claude analyzes the query and writes its response. Any claim derived from the source material carries a precise citation based on the chunks and context that were provided. Cited text references the source documents, which is meant to minimize hallucinations.

No file storage is required for any of this, and the feature integrates with the Messages API. Anthropic presents those two properties as the reason the approach is flexible and easy to use.